Linked billing on the Claude Platform (beta) can bill Claude API usage to a customer's organization, but the requests themselves run in the third-party platform's organization. As a result, settings in the customer's organization, such as IP allowlists, encryption keys and data retention, don't apply to those requests.